**Works at home, missing at the office**

A marketing analyst uses Claude Pro on his own account and a Claude Team plan at his agency. On the personal account, a server he connected supplies Claude with task instructions as well as tools. He expects the same on the work account, finds the feature off, and asks why.

The two plans have different defaults. Skills over MCP lets a connected MCP server give Claude skills, meaning the instructions for doing a task well, alongside its tools. At general availability the feature was on for Pro, Max, and Ultra plans but off by default on Team and Enterprise plans. On those two plans the organization can turn it on, so his request goes to his agency. The Claude changelog also says the feature turns on by default for eligible Team and Enterprise members on January 21, 2027.